Before migration day, a programmer at a language-learning startup is drawing up a checklist for moving the tutoring app from Claude Sonnet 5.5 to Claude Sonnet 5.6. The app's API requests tell Claude to skip reasoning at the start, and she needs to know what should replace that instruction and when.

Anthropic's December 21, 2026 changelog advises apps that set `thinking.type` to `between_tools` to change the value to `adaptive`, and to do it before switching to Sonnet 5.6:

```
Before: thinking.type = between_tools
After:  thinking.type = adaptive
```

The order matters because thinking can't be turned off on Claude Sonnet 5.6, and requests still carrying `between_tools` return a 400 error there. With `adaptive`, Claude Sonnet 5.6 decides how much to reason before it answers. Her checklist therefore puts the `thinking.type` edit first and the move to `claude-sonnet-5-6` second.